Opus has the longest list among the Claude families your eligible customers can use with safety data in your bucket or theirs: `claude-opus-4-5-20251101`, `claude-opus-4-6`, `claude-opus-4-7`, `claude-opus-4-8`, `claude-opus-5`, `claude-opus-5-5` and `claude-opus-5-6`. Sonnet contributes four (`claude-sonnet-4-6`, `claude-sonnet-5`, `claude-sonnet-5-5`, `claude-sonnet-5-6`), Fable three (`claude-fable-5`, `claude-fable-5-1`, `claude-fable-5-2`) and Haiku two (`claude-haiku-4-5-20251001`, `claude-haiku-5-5`). Together they make up the supported models for offering Enterprise Frontier Safeguards (EFS) to customers, which is in beta.